Three rounds of revision are not quite enough for the seating charts that an agent builds in a conference-planning app. The developer never chose that number, and he asks whether he can allow fifty rounds instead.

His sessions use outcomes in Claude Managed Agents (beta), where the agent revises an artifact until it satisfies a rubric of criteria or runs out of iterations. The limit comes from `max_iterations` on the `user.define_outcome` event. The field is optional, and leaving it out gives the default of 3, which explains what he saw. Fifty is out of reach, because the maximum is 20. He settles on 10:

```json
{
  "type": "user.define_outcome",
  "description": "Build a banquet seating chart in .xlsx",
  "rubric": { "type": "file", "file_id": "file_01..." },
  "max_iterations": 10
}
```